**`platform_workspace_rate_limit_deleted`**

`platform_workspace_rate_limit_deleted` is the Claude Compliance API activity type recording that a workspace rate limit was deleted. Its object, `PlatformWorkspaceRateLimitDeleted`, comes back from `GET /v1/compliance/activities` with three strings that describe the limit: `limiter_type` is the type of rate limiter, `model_group` is the model group that the limit applied to, and `workspace_id` identifies the workspace. The object has no `value` field.